Noor maintains a lesson-planning plugin that many teachers installed from Anthropic's directory. She is tired of questions from newcomers and would like to hide the listing while current users carry on and keep receiving her fixes.

Taking the listing down won't work that way. The control is **Delist plugin**, in the page header's menu on the plugin's page in the developer portal at claude.ai/directory/manage, and it affects existing users as well as new ones. Once a live plugin is delisted, people who already installed it stop getting updates, and their copy may be removed.

If Noor wants the teachers to keep getting fixes, she leaves the plugin listed and continues releasing by merging to the tracked branch, which is where the directory checks for new versions. If she does delist, she should tell the teachers that they could lose the plugin.